**Q: I mostly do video and motion graphics, not programming. Does the model picker in Abo Fles cover that kind of work, and what does it choose between?**

It does cover it, according to the plugin's Claude marketplace listing. The `abofles` component of the Abo Fles plugin makes two choices for every subagent, the helper agents that carry out parts of a task. The first is the model: haiku, sonnet, opus or fable. The second is the effort level, which ranges from low to max. The listing says that this applies to coding, design and marketing work, and the areas it names include software, UI/UX, graphic, video, motion, 3D and social work. Video and motion are both on that list.